**One path for both sending a file and seeing what is stored**

On Claude Platform, uploading a file and listing files go to the same URL path, and the HTTP verb decides which one happens:

```http
POST /v1/files
GET /v1/files
```

The `POST` request uploads and is called UploadFile; the `GET` request lists and is called ListFiles. Reading a file's metadata, downloading its content and deleting it are handled by GetFile, DownloadFile and DeleteFile, bringing the total to five operations. Together they form the Claude Files API, which has left beta and works without an `anthropic-beta` header.